**Why a config edit on a running host has no effect yet**

An operator edits `settings.json` or `CLAUDE.md` on a live runner host, and new sessions behave as before. A runner restart is needed, because a Claude Code self-hosted runner reads host configuration a single time, at startup. Every session gets a separate config directory built from that capture, so the image's settings, `CLAUDE.md`, hooks, agents, commands and skills serve as user-level baseline configuration. The thing being captured is the host's `~/.claude/` directory. Self-hosted environments are a Team and Enterprise public beta.